A body shop estimator turned software tester is checking quote tasks in the desk_agent eval from Anthropic's claude-cookbooks repository and sees the payable labor come out well below what the shop billed. She wants the arithmetic behind it.

Step 9.4 of the fictional Acme Insurance manual takes the lower figure at each point. The part price is the lower of the billed price and the Appendix A list price. Labor is the lower of billed hours and Appendix A book hours, multiplied by the lower of the shop's rate and the 3.4 cap for the shop's state and that labor type. When a surviving line has entries in the column "Book hours include the labor for", no labor is paid on those catalogue numbers anywhere on the estimate, though their parts are still paid. This holds for ordinary and supplement lines alike, even when the including line's own labor is unpaid.